Anjali, a firmware developer who is comfortable with code, has been asked to help with a board schematic and would like to describe the circuit in a text language. She also wants to know how that would relate to KiCad. Diode Computers develops and maintains two things that fit her question. The first is Zener, a domain-specific language for describing printed circuit board (PCB) schematics, built on top of Starlark. The second is pcb, which uses the Zener language to provide automations on top of KiCad. The division is simple to remember: Zener is the language in which a schematic is described, and pcb is the tooling that uses Zener to add automations over KiCad. Anthropic introduced both in its December 12, 2025 article "Making Claude a better electrical engineer."